**`model` and `execution_identity` on a new Bedrock agent**

`model` and `execution_identity` both need values when you define an agent in Claude Managed Agents on Amazon Bedrock (beta), a difference from the Claude API guides. `model` (`Model` in C# and Go) takes the inference profile ID of a Claude model, such as `us.anthropic.claude-sonnet-5-5` in a US region. `execution_identity` (`executionIdentity` in Java and PHP, `ExecutionIdentity` in C# and Go) names the IAM role that the agent's sessions run as, unless a session names another role.